**Can an existing session switch to async tool calls?**

No. In Claude Managed Agents (beta), whether an agent can work and respond while tool calls are open is decided once, in the request that creates the session. A session that already exists can't have the behavior turned on or off. That single choice also applies beyond the primary thread: subagents follow it, and so do the threads of workflow runs. The creation-time setting that carries the choice is `async_tools`.